Lessons on running engineering teams, making roadmap decisions and thinking about career paths in the AI era are the stated offering of one webinar series on claude.com. Those three themes belong to the series titled "Guest Lecture Series: Leadership in Engineering," which presents them in webinar form through invited guest speakers.